**Which secret managers a self-hosted server can use**

Four products can hold vault credential secrets for self-hosted Claude Managed Agents, and each has its own identifier in the server's settings file. HashiCorp Vault is written `hashicorp_vault`, and Azure Key Vault is `azure_key_vault`. Google Cloud Secret Manager goes by `gcp_secret_manager`, while AWS Secrets Manager is `aws_secrets_manager`. Note the spelling: the AWS value has the plural "secrets" and the Google Cloud value has the singular. The identifier goes in the `type` field of the `secret_store` section.